Following a deal from end to end can mean asking Claude, "Summarize every call in the Contoso deal from first touch to now." Writing up user interviews can start with "Pull the themes from this month's customer interviews." Two related customer-facing tasks are reviewing sales calls, for instance the objections raised across discovery calls, and tracking which customers asked for a feature. The Claude marketplace listing that suggests these four uses is that of the tl;dv connector, built on tl;dv's AI notetaker and meeting recorder.